A data analyst at a publishing house wants a chart of Claude use for January 15 through January 21. He sends January 21 as the end of the range and gets only six points.

The Get Activity Summaries endpoint of the Claude API treats `starting_date` as inclusive and `ending_date` as exclusive. To include January 21, he sets the end one day later:

```
GET /v1/organizations/analytics/summaries?starting_date=2026-01-15&ending_date=2026-01-22
```

The response holds one entry per day in the `data` array, in ascending date order, so the seven entries can be plotted without sorting. It uses the same `data` / `next_page` envelope as the other analytics list endpoints, which lets him reuse the parsing code he wrote for them. The endpoint is available to organizations on a Claude Enterprise plan and needs an API key with the `read:analytics` scope.